**Commands and paths: what differs in Claude Code 2.1.321**

Four changes in Claude Code 2.1.321 concern how commands, programs and folders are handled. The table compares them.

| Area | Applies to | Behavior in 2.1.321 |
|---|---|---|
| Copy and move commands | `cp` and `mv` spelled by a path, such as `/bin/cp` | They get the same path checks as plain `cp` and `mv`. |
| Finding programs on Windows | Programs Claude Code starts itself, such as git | The search skips relative PATH entries, UNC PATH entries and links onto a network share, and it picks up PATH changes from settings. |
| Long commands | Background command notifications and TaskStop results | For a command over 1,000 characters, Claude sees only its start and end. |
| Nested skills | `.claude/skills` folders inside `~/.claude/plugins` | They no longer load when Claude works on files there. |

The first two rows deal with different programs. The `cp` and `mv` change is about checking a command regardless of how its name is written. The Windows change is about which PATH locations Claude Code searches when it launches a program such as git on its own behalf.

The last two rows both reduce what reaches Claude. Shortening long commands in notifications and TaskStop results saves context. The nested skill change applies only to `.claude/skills` folders under `~/.claude/plugins`, in the case where Claude is working on files in that location.